**Worked example: moving Einstein Bots to Agentforce with Agentforce ADLC**

Suppose a team has several Einstein Bots and wants Agentforce agents in their place. The team adds Agentforce ADLC, the plugin in the Claude marketplace on claude.com for the Agentforce Agent Development Life Cycle. The plugin is meant for authoring, discovering, scaffolding, deploying, testing, securing and optimizing .agent files, which hold Agentforce Agent Script.

*The upgrade.* The skill for this job is agentforce-bot-upgrade. The plugin's listing says that it upgrades Einstein Bots into Agentforce agents "end-to-end in a single pass." It does so by orchestrating a series of steps. These include generating an Agent Spec for each bot, reconciling planners across the bots, and authoring with another skill from the same plugin, agentforce-generate.

*A later edit.* A developer then wants to review one of the .agent files and change it. Reviewing or changing such a file is a trigger for agentforce-generate, as is creating one, and the same holds for aiAuthoringBundle metadata. The skill's range with Agent Script extends from building and modifying agents to auditing, repairing, optimizing, debugging and deploying them.

*Documenting an agent.* To get a readable record of how one agent is put together, the team turns to agentforce-architecture-analyze. This skill works on a single Agentforce agent and captures its declared architecture: the planner, topics, actions, flows, Apex, prompt templates and NGA plugins. The output is a human-readable architecture document together with Mermaid output.